# Forum answer: "The Rust builder never mentions my schema. Is it being sent?"

**Question.** I am using the Claude Rust SDK with Claude Opus 5.6 to pull bug reports out of chat messages. My `MessageCreateParams` has a model, a token limit and messages, and nothing about the output format.

**Answer.** It is sent. For typed JSON outputs in Rust, the type is named on the call, between the angle brackets of `parse()`, and the builder stays free of it:

```rust
#[derive(Debug, Deserialize, JsonSchema)]
struct BugReport {
    title: String,
    component: String,
    is_regression: bool,
}

let question = MessageParam::user("File a bug: search crashes since the last update.");
let params = MessageCreateParams::builder()
    .model(Model::ClaudeOpus5_6)
    .max_tokens(1024)
    .messages([question])
    .build();
let response = client.messages().parse::<BugReport>(params).await?;
println!("{:?}", response.parsed_output?);
```

When `parse::<BugReport>` runs, the SDK transforms the schema of `BugReport` and puts it in the request as `output_config.format`, the Claude API field that sets the format of the response. The deserialized struct is then available through `response.parsed_output?`. The `JsonSchema` derive (from `schemars`) and the `Deserialize` derive (from `serde`) are both needed on the struct.

Two consequences are easy to miss.

First, the type parameter determines the format. Calling `parse::<BugReport>` on one turn and `parse()` with a differently shaped struct on the next changes `output_config.format`, and a change to that field invalidates any prompt cache for the conversation thread.

Second, a successful deserialization says nothing about string length. The Claude API leaves string lengths and some nonstandard schema keywords unenforced, both for JSON outputs and for strict tool inputs. If the issue tracker caps `title` at 120 characters, add that check in your own Rust code after reading `parsed_output`.